**Logging the arguments sent to a remote tool**

Suppose an application connects several remote Model Context Protocol (MCP) servers to one Messages API request through the MCP connector (beta) and wants a log line for every call. The arguments appear in an object called `input`. The tool appears as `name`, its server as `server_name`, and the call's identifier as `id`, with a value such as `mcptoolu_014Q35RayjACSWkSj4X2yov1`. All four belong to the response's content block whose `type` is `mcp_tool_use`.

```python
for block in response.content:
    if block.type == "mcp_tool_use":
        print(block.id, block.server_name, block.name, block.input)
```

Here `response` is the value that the Python SDK's `client.beta.messages.create` returned.